The `MaxTokens` field of `anthropic.MessageNewParams` feeds a check that the Anthropic Go SDK runs ahead of a non-streaming Messages request. From that number, the SDK works out how long the request could take. An estimate above 10 minutes stops the call locally: nothing goes to the Claude API, and `client.Messages.New()` returns the error `streaming is required for operations that may take longer than 10 minutes`. Streaming the response with `client.Messages.NewStreaming()` is the recommended way around it, and a non-zero `option.WithRequestTimeout()` on the client or request also prevents it.